**Q: I'm new to this and run the Claude Enterprise MCP tunnel stack with Docker Compose. After a compromise, can I just remove `data` from wherever my shell happens to be?**

Give the full path instead. The `data/` directory can hold the private key of the certificate authority (CA) or server certificate, and deleting it is how you remove the stored credentials on Docker Compose. Spelling out the whole path protects other directories that are also named `data`.

```bash
sudo rm -r /path/to/mcp-tunnel/data
```

Replace `/path/to/mcp-tunnel` with this install's own deployment directory. If your security team needs evidence, put one copy in encrypted offline storage before you run the command. Removing the credentials keeps a new install from using the old CA again.